Within the Mythos line, Claude Mythos 5.2 holds the position of current model. Claude Mythos 5.1 (`claude-mythos-5-1`), released on September 1, 2026, is the earlier version, although its status is still Active (verification required). For applications built on the 5.1 release, Anthropic publishes a migration guide that explains what changes when moving from Claude Mythos 5.1 to Claude Mythos 5.2.